**Which organization does this token belong to?**

Ask that before linking a Google Cloud Storage bucket to its first workspace under Enterprise Frontier Safeguards (EFS, beta). The answer must be the Anthropic organization whose workspaces will use the bucket, and the same check applies to the organization open in the Claude Console. One successful link shuts every other Anthropic organization out of that bucket for customer-owned storage and removes your ability to delete its record. Linking is repeated for every workspace, through the Data retention page or `POST /v1/organizations/workspaces/{workspace_id}`. The record that becomes undeletable is the storage destination, named External Storage in the Admin API.